**Q: I keep hearing about having one LLM delegate to others. What kinds of work is that actually good for?**

That design is the orchestrator-workers pattern, in which an orchestrator LLM analyzes a task, picks subtasks at runtime and assigns them to worker LLMs. The Claude Cookbook's Python recipe "Orchestrator workers" (December 19, 2024) names three areas where it excels:

- Content generation that needs multiple perspectives, such as marketing, documentation and creative writing.
- Analysis tasks that benefit from different analytical lenses.
- Problem-solving where the way to decompose the work depends on the problem.

More generally, the pattern suits complex tasks whose subtasks you can't predict in advance. When the output is single and simple, latency is critical, or the subtasks never change, choose something simpler.